A market-research agent lets Claude run server tools before answering. Following a refusal and two rejected discounted retries, the agent's last-resort resend ran those tools a second time, with nobody asked.

Under fallback credit (beta on the Claude API, header `fallback-credit-2026-07-01`), a retry carrying the refusal's credit token is billed at cache read prices. A retry with no token would run server tools again. Add that attempt only when the refused response has no `server_tool_use` or `mcp_tool_use` blocks. In Python, with `attempts` as a list of (messages, token) pairs:

```python
types = {block.type for block in response.content}
if types.isdisjoint({"server_tool_use", "mcp_tool_use"}):
    attempts.append((messages, None))
```

When such blocks are present and the token attempts are rejected, the 400 error reaches the application. The agent can then show the cost or ask the analyst before the tools run again.